**Blocking Claude Code's API calls to GitLab, Bitbucket, or Azure DevOps**

You may want Claude Code to stop calling your code host's web API, which can receive your token or password during `/ship` and `/steward`. Two consequences come with the fix. `/ship` will no longer commit or push, and the host will still be contacted by the git commands that Claude Code runs on its own. To apply the block, list the host by name, leaving off any port number, in the `sandbox.network.deniedDomains` setting.